**Finding the right tool group in the Bitmovin connector for Claude**

The Bitmovin connector brings the Bitmovin platform into Claude, and its listed tools carry one of five name prefixes: `encoding_`, `general_docs_`, `observability_`, `player_` or `streamlab_`. The prefix is the quickest guide to where a task belongs.

**If the task involves Encoding,** there is one listed tool, `encoding_ask_bitmovin_encoding`.

**For a question about documentation or SDK examples,** look under `general_docs_`. Three tools are listed there: `general_docs_ask_bitmovin_docs`, `general_docs_fetch_docs_page` and `general_docs_search_bitmovin_sdk_examples`. Their names use three different verbs (ask, fetch and search).

**When the work concerns Player,** six tools apply. Two name the player configuration, `player_describe_player_config` and `player_validate_player_config`. One names a stream, `player_render_stream`. The other three name licenses: `player_get_license`, `player_list_licenses` and `player_list_license_domains`.

**Stream Lab work** falls under `streamlab_`. The listed tools are `streamlab_createStream`, `streamlab_createStreamTarget` and `streamlab_deleteStream`, which makes two create tools and one delete tool.

**Anything about impressions, queries, filters or metrics** belongs to the `observability_` group, the largest of the five.

Spelling matters when referring to these tools, because the groups do not share one naming style. The Encoding, documentation and Player tools separate every word with underscores, as in `player_list_license_domains`. The Stream Lab tools switch to camel case after the prefix, as in `streamlab_createStreamTarget`. The word "stream" turns up in two groups, so `player_render_stream` is a Player tool while `streamlab_createStream` is a Stream Lab tool.